**Q: New to Claude Code. When I spot a typo in the middle of a long prompt, do I really have to arrow-key back to it? Same question for picking from those popup lists.**

Not in fullscreen rendering, the research-preview mode of the Claude Code CLI that adds mouse support. Run `/tui fullscreen` to switch to it. Once it is active, click anywhere in the prompt input and the cursor moves to that spot in the text you are typing.

The suggestion lists respond to the mouse too. When you type `/` for a command or `@` for a file and the list appears, hovering highlights the row under your cursor, and clicking a suggestion accepts it.